Why does one cell in a hillclimb `report.html` get a heat tint while its neighbour stays neutral? The renderer tints according to a boolean, `significant`, which is true when the confidence interval over per-case deltas versus the baseline excludes zero. Differences within noise remain untinted, though their figures are retained for audit. That boolean belongs to a `PairedDelta`, found by split and then metric id inside `Variant.paired` in the hillclimb/v2 `state.json`.

```ts
{ mean: number, ci_lo: number, ci_hi: number, n: number, significant: boolean }
```